The tax-season-organizer skill in Anthropic's Small Business plugin counts a contractor as requiring a 1099-NEC form when paid USD 600 or more for services. Payees paid USD 400 to USD 599 go in a near-threshold table flagged for accountant review, with a note to verify that no additional payments were missed. The summary of its 1099 prep package gives four counts: total contractors paid, those requiring a 1099-NEC, those missing a W-9 form (with the January 31 filing deadline noted), and those near the threshold.